# Questions about remembered model choices in Claude Desktop on 3P

These answers cover Claude Desktop on third-party (3P) when the administrator leaves `alwaysStartWithDefaultModel` unset. That key, when `true`, starts new work on the default model instead of the user's last choice.

**What does a user start on before choosing anything?**
The default model at its starting effort level. This lasts until the user picks a different model or effort level.

**What happens after the user chooses?**
Claude Desktop remembers the choice, and the user's new conversations and sessions begin from it.

**Does a model picked on a project's page spread to everything else?**
Not in Claude Desktop 20.12914.0 or later. Such a pick covers only the chats and tasks that the user starts on that page.

**Which model does a new project chat use?**
In Claude Desktop 19.28495.1 or later, it uses the model that the user saved for new projects in **Settings**, provided that the model is on the administrator's list. A user who saved none gets the default model.

**And if the administrator has removed the saved model from the list?**
The project chat starts on the default model. In Claude Desktop 20.10192.0 or later, it starts on the model that replaces the saved one, if there is such a model.

**Are remembered choices lost when the administrator sets `alwaysStartWithDefaultModel` to `true`?**
No. Claude Desktop keeps what users saved earlier. If the administrator turns the setting off later, the saved choices apply again.